An integration engineer named Tomasz has been asked to bring a system his company recently adopted into DataHub. Before writing any code, he wants a written design that says what kind of system it is, how its objects correspond to DataHub's entities, and how the integration should be structured.

The `datahub-connector-planning` skill, part of the DataHub Skills plugin in the Claude marketplace, plans new DataHub connectors. It works in three steps. First it classifies the source system, meaning the system the connector is being built for. Next it researches that system, either with a dedicated agent or through inline research. Finally it generates a blueprint file named `_PLANNING.md`, which includes the entity mapping and the architecture. Tomasz ends up with that file as the plan for his connector.